A Linux machine whose architecture is neither x64 nor arm64 falls outside current support for seccomp-based Unix socket blocking in Anthropic Sandbox Runtime (srt). For x64 and arm64, the package already contains static `apply-seccomp` binaries and BPF filters generated in advance, so the blocking works at runtime with no compilation tools or external dependencies. A user on any other architecture can sandbox commands only by going without Unix socket blocking, and the configuration setting for that is `allowAllUnixSockets: true`.